# Decision guide: Claude Fable 5.2, Opus 5.6, Sonnet 5.6, or Haiku 5.5

Capacity will not settle a choice among these four Claude models, since each offers a 1M-token context window and 128K max output. They differ in price, speed, knowledge cutoff, and thinking defaults.

| Model | Input / output per million tokens | Comparative latency | Reliable knowledge cutoff | Default effort (Claude API) |
| :-- | :-- | :-- | :-- | :-- |
| Claude Fable 5.2 | $8 / $40 | Moderate | June 2026 | `high` |
| Claude Opus 5.6 | $4 / $20 | Moderate | October 2026 | `medium` |
| Claude Sonnet 5.6 | $2 / $10 | Fast | October 2026 | `medium` |
| Claude Haiku 5.5 | From $0.10 / $0.50 | Fastest | June 2026 | `medium` |

**If latency or price matters most,** Claude Haiku 5.5 has the Fastest rating and the lowest starting price. The ratings are relative to the current lineup, and real response time varies with prompt length, output length, and thinking effort.

**If the task is well scoped,** consider Claude Sonnet 5.6. It is built for coding, agent, and enterprise workloads of that kind, such as bug fixes, targeted code generation, data analysis, content creation, visual understanding, and agentic tool use.

**If recent knowledge matters,** Claude Opus 5.6 and Claude Sonnet 5.6 have the later cutoff, the date through which a model's knowledge is most extensive and reliable.

**If thinking behavior matters,** note that all four use adaptive thinking, where the model decides how much to think and the effort parameter steers it. It is listed as always on for Claude Fable 5.2, Claude Opus 5.6, and Claude Sonnet 5.6. Claude Haiku 5.5 is listed as adaptive without that qualifier.